**Drafting your first email to the Anthropic account team about ZDR on Amazon Bedrock**

Some companies can offer zero data retention (ZDR) to eligible business customers ("end customers"). On Amazon Bedrock, ZDR applies to a whole AWS account, and the setup begins with a message to your Anthropic account team. Here is a sample with notes.

> We plan to use the accounts `cust-a` and `cust-b`. Of these, `cust-b` serves Claude Fable. Can we offer ZDR, and do the terms we accepted earlier cover it?

**On the account list.** After opt-in, ZDR covers everything an account sends to the models in AWS's program, which might not include every model your terms cover. List accounts that will carry only eligible end customers. Ineligible end customers and your own usage belong in an account that you don't opt in. Leave out any account that already serves end customers with Enterprise Frontier Safeguards.

**On Claude Fable.** Hold the opt-in for `cust-b` until the team answers. A later step sets the retention mode to `none`, which makes Bedrock block any model that would store requests or responses. That mode can block Claude Fable, so don't change the mode on `cust-b`; contact the team. If an account or project was set up for Enterprise Frontier Safeguards, ask before changing its mode.

**A line to add if it applies.** If your user profiles (whose IDs attribute requests to end customers) are on Claude Platform on AWS, ask how to get ZDR.

**Work for your side.** A Bedrock-only company might have no Anthropic organization. Its admin creates a free account at https://portal.anthropic.com, selecting **Company or organization**, before access is requested, and profiles are created there later. If your organization has Legacy ZDR and also serves end customers on Claude Platform, accepting the terms turns on ZDR in every workspace without 30-day retention, so separate that traffic first.